**`--add-dir` and skill loading in Claude Code**

The `--add-dir` flag specifies additional directories for Claude Code. In version 2.1.32 (February 5, 2026), Claude Code began loading skills from those directories automatically. The skills covered by this change were the ones defined in a `.claude/skills/` folder inside a directory that had been added with `--add-dir`.